Priya runs IT for an architecture firm on a Claude Team plan. Months ago she made everyone log in through the company's identity system, and now she wants that login to be a choice again while she reviews the setup.

The control she needs is the single sign-on (SSO) requirement toggle. As an Owner, she opens the Organization and access settings at claude.ai/admin-settings/organization and switches off "Require SSO for Claude" in the Authentication section. The toggle can be turned off at any time, and doing so makes SSO optional for all users.

Enterprise plans work the same way. For a Claude Console organization, the matching toggle is "Require SSO for Console", which can likewise be switched off at any time to make SSO optional.